The `--all` flag on `ant auth logout` clears out the Claude Platform `ant` CLI completely: tokens are revoked on the server, and every profile and credential is removed.

```bash
ant auth logout --all
```

It is the cleanup to run after an `org:admin` sign-in to a Claude Console organization when the profile you signed in under is your only one. Running it keeps that profile from remaining the active one. With another profile available, switch back to it instead.